**Q: My MCP client talks to servers over HTTP. If the user hits "stop" halfway through a tool call, what message do I send to cancel it?**

Close the stream. In SEP-2575 ("Make MCP Stateless", a Final Standards Track proposal for the Model Context Protocol, created 2025-06-18), a server MUST interpret the client closing the SSE (server-sent events) response stream as cancellation of that in-flight request. The signal is unambiguous because every HTTP request gets its own response stream, so a disconnect can only refer to one request. STDIO works differently and uses a `notifications/cancelled` notification. SEP-2575 records the design as it was accepted, so check the current MCP specification for any later changes.